**How to make everyone in an organization use one effort level in Claude Code**

Claude Code admins can fix the effort level for all members of their organization with a managed setting called `lockedEffortLevel`. Anthropic announced the capability in the Claude changelog on Dec 8, 2026. The steps below follow an admin who wants the entire organization working at `high`.

1. **Check the Claude Code version.** The lock works in Claude Code 2.1.340 and later, so the admin first confirms that people in the organization are running 2.1.340 or a newer release.

2. **Decide on the level.** The setting locks one effort level for the whole organization. This admin chooses `high`, the same value that appears in Anthropic's own illustration of the feature.

3. **Add the setting to managed settings.** The admin puts `lockedEffortLevel` in the organization's managed settings, the `managed-settings.json` file, with the chosen level as its value:

```json
{
  "lockedEffortLevel": "high"
}
```

With that entry in place, everyone in the organization works at the level the admin selected, which here is `high`. An admin who wants a different level for the organization uses the same `lockedEffortLevel` setting and supplies that level as the value instead.